**Q: I tested my plugin's agent and it stumbled on a few tasks. I take it the next move is to revise the system prompt where it struggled and then test again?**

That is the approach that plugin-dev's system prompt design guide (`system-prompt-design.md`, in the agent-development skill) describes under "Iterate Based on Results". After testing the agent, it lists five steps:

1. Identify where it struggled.
2. Add missing guidance to the system prompt.
3. Clarify ambiguous instructions.
4. Add process steps for edge cases.
5. Re-test.

The three middle steps are all edits to the prompt, covering guidance that was absent, wording that was ambiguous and edge cases that need their own process steps.